Accepting the Business Associate Agreement (BAA) from Anthropic happens in the Claude Console on Claude Models on Google Cloud (Anthropic managed), in connection with HIPAA readiness, a permanent configuration. Anthropic then emails a record of your acceptance to the address entered during account setup. One exception applies: when any workspace has a customer-managed encryption key, the email might not be sent. In that case, download the BAA from the **HIPAA compliance** card after you accept.